**Finding out who touched an attestation, and when**

*Our dashboard has "changed by" and "changed at" columns for Security posture attestations. Which fields fill them?*

Use `actor` and `created_at` on the `org_security_control_attestation_updated` activity from the Compliance API's Activity Feed, and branch on the actor's `type`.

For a person's change, the actor is a `user_actor`, and `created_at` is the time of that change:

```json
"actor": {
  "type": "user_actor",
  "email_address": "priya@example.com",
  "user_id": "user_01WxYzAbCdEfGhJkMnPqRsTu",
  "ip_address": "192.0.2.34",
  "user_agent": "Mozilla/5.0..."
}
```

An automatic change, such as `action` `lapsed`, has a `system_actor` instead. There, `created_at` is when the change was recorded, and that can be later than the change itself, so "recorded at" is the more accurate label for those rows.